`created_at` is the primary sort field for the Compliance API's Activity Feed, the log of who did what and when in a Claude organization. The feed returns the most recent activity first and older ones after it. When two activities carry the same `created_at` value, the feed uses their activity IDs to decide which comes first. A client that re-sorts stored records by timestamp alone drops that tiebreaker.